**Empty EFS status and no mark: should I just mark every profile?**

*Several of our user profiles have no `programs.efs` value and no eligibility mark, including the one that represents our whole app. Can I mark them all to get things moving?*

No. Create and mark a user profile only when the customer has no mark and you found them eligible for Enterprise Frontier Safeguards (EFS). The user profile for your whole application should not be marked. This marking step also doesn't apply to customers who apply to Anthropic directly.

After marking, read the EFS status in `programs.efs` (`Programs.Efs` in C# and Go) again, without any beta whose name starts with `user-profiles-`. If it is still `null` for a marked customer, ask your Anthropic account team.